**Duplicated message boxes and inner scroll areas in Claude**

A text box for chatting, built into an interface that already lives inside a Claude conversation, repeats what Claude itself provides. A scrollable region inside an inline card works against the expectation that the card's height adjusts automatically to fit what it contains. Anthropic's design guidelines for MCP Apps name both as patterns to avoid: chat inputs or conversational UI copying Claude's features, and nested scrolling.